# Exercise set: predicting Claude prompt cache accounting

These problems concern the `usage` fields of Claude Messages API requests that use prompt caching. The figures in problems 1 and 2 are illustrative.

**Problem 1.** A prompt has 30,000 tokens that are already cached, then 4,000 new tokens ending at the last cache breakpoint, then 200 more tokens. What does each field report?

*Solution.* The last breakpoint is the dividing line. Before it, the cached part gives `cache_read_input_tokens` = 30,000, and the part being cached now gives `cache_creation_input_tokens` = 4,000. The 200 tokens after it are not eligible for the cache and appear as `input_tokens` = 200.

**Problem 2.** How much input did that request process?

*Solution.* Apply the sum:

```text
total_input_tokens = cache_read_input_tokens + cache_creation_input_tokens + input_tokens
```

The result is 34,200. Quoting 200 would misstate the picture for both costs and rate limits, because effective caching usually leaves `input_tokens` much smaller than the total.

**Problem 3.** The second request of a tool-use loop sends the user message, `thinking_block_1`, a `tool_use` block and `tool_result_1`, with the breakpoint on `tool_result_1`. The reply contains `thinking_block_2` and a text block. Which blocks does this request cache?

*Solution.* It caches the four items it sent. A request caches request content, so `thinking_block_2` and the reply text are left out.

**Problem 4.** A later request reads `thinking_block_1` from the cache. May a token budget ignore it?

*Solution.* No. Thinking blocks read from the cache are counted as input tokens in the usage metrics, so cost calculations and token budgets have to include them.